**With thinking on, how do I print Claude's reasoning and its final answer separately in PHP? I assumed the answer would be the first item in the content.**

It isn't first when thinking is present. In an Anthropic PHP SDK response from the Claude API, `$message->content` is an array of typed blocks, and any `ThinkingBlock` objects (the reasoning) come before the `TextBlock` (the answer). There can be more than one thinking block, so loop over the array and branch on each block's kind:

```php
use Anthropic\Messages\ThinkingBlock;

foreach ($message->content as $block) {
    if ($block instanceof ThinkingBlock) {
        echo $block->thinking;
    } elseif ($block->type === 'text') {
        echo $block->text;
    }
}
```

Reasoning lives in `->thinking`, and the answer lives in `->text`.